For two years, the lead developer of a bank's intrusion alert summarizer has learned that a model was going away only when someone mentioned it in chat. Her tool now calls Claude Mythos 5 (`claude-mythos-5`), and she wants a dependable place to check whether it is still in service and how long it is promised to stay.

Claude Platform answers both questions on its "Model deprecations" page, at https://platform.claude.com/docs/en/about-claude/model-deprecations. That is where a developer finds a Claude model's lifecycle status and the retirement commitment that applies to it.

For Claude Mythos 5, released June 9, 2026, the status is "Active (verification required)", since only organizations verified through Anthropic's verification programs can use it. Retirement is set for not sooner than June 9, 2027. She bookmarks the deprecations page and rereads the Claude Mythos 5 entry before each planning cycle.